**We have a parent organization with several linked organizations under it. Can one key download plugin archives from each of them, or do we need a key per org?**

One key can do it, provided it is the right kind. It must be a `read:org_audit` Admin API key or a `read:compliance_org_data` Compliance Access Key (accepted only while the Compliance API is enabled), created for all of the parent organization's linked organizations. With such a key, call Download Plugin Version Archive in Anthropic's Plugins API and name the child organization in the `organization_id` query parameter. This works for any child organization that has access to the Plugins API, which is limited to Claude Enterprise organizations, and it includes plugins in members' personal marketplaces.